`JsonSerializer.SerializeToElement(...)`, from `System.Text.Json`, produces each value in the `Schema` dictionary of `JsonOutputFormat` in the Claude C# SDK. That dictionary holds the raw JSON schema for structured outputs, which Claude's response will follow. The method converts the string `"object"` for `["type"]`, an anonymous object for `["properties"]`, a string array for `["required"]`, and `false` for `["additionalProperties"]`.

```csharp
Schema = new Dictionary<string, JsonElement>
{
    ["type"] = JsonSerializer.SerializeToElement("object"),
    ["properties"] = JsonSerializer.SerializeToElement(new { email = new { type = "string" } }),
    ["required"] = JsonSerializer.SerializeToElement(new[] { "email" }),
    ["additionalProperties"] = JsonSerializer.SerializeToElement(false),
},
```